An operations engineer at a game studio handles failures in his Slack automation by looking only at the HTTP status. Every 403 produces the same alert, so nobody on call knows which problem occurred when a change to Claude's workspace settings fails.

The Claude API's beta Update Slack Workspace endpoint for Claude Tag (`POST /v1/organizations/claude_tag/slack_workspaces/{id}`) identifies its own errors more precisely. The code is the value of `error.details.error_code` in the response body. Four codes share status 403, among them `api_key_scope_missing` and `claude_tag_writes_not_enabled`, so the status alone cannot tell them apart.

He should read `error.details.error_code` and put it in the alert. His handler also needs a fallback branch, because this endpoint, like any method, can return the Claude API's general HTTP errors as well.